A file of hive-inspection notes has vanished from a beekeeping logbook app that runs on Claude Models on Google Cloud (Anthropic managed). The developer wants a record of the call that removed it. Deleting feels like an administrative act, so he searches the Admin Activity audit logs and finds nothing there.

He is looking under the wrong log type. The service has two audit log types, Data Access and Admin Activity, and a route is logged as Data Access unless it is stated to be otherwise. The files routes follow that default, `DELETE /v1/files/{file_id}` included. So do the Messages, message batches, models and skills routes.

One more step applies: Data Access logs must be turned on. To get a trail of file, batch, message, model and skill calls, he turns on Data Access logs for the `claude.googleapis.com` service and searches that log type.